For an airport lost-and-found service on Claude Platform on AWS, one developer writes single-request item descriptions while another builds a matching agent. They would like one model picker for both, with a way to spend fewer tokens on easy cases.

The effort parameter controls that token spend, and one picker works: Claude Platform on AWS supports effort on an identical set of 15 models for the Messages API and for Managed Agents. The set is Claude Fable 5.2, 5.1 and 5; Claude Opus 5.6, 5.5, 5, 4.8, 4.7, 4.6 and 4.5; Claude Sonnet 5.6, 5.5, 5 and 4.6; and Claude Haiku 5.5. No Claude Mythos model is in it.

The setting lives in different places. Messages API requests use `output_config.effort`, while Managed Agents takes `effort` on the agent's model object or in a session's model override. Claude Opus 4.5 is deprecated on Anthropic-operated platforms.